Over several months, a startup's only DevOps engineer has piled up guardrails in Claude Code, many with elaborate regular expressions and most set to fire on everything. Lately the checks feel sluggish, and he wants to speed them up.

He built them with hookify, the plugin in Anthropic's claude-plugins-official repository that defines hooks as markdown rule files. When a hook seems slow, the hookify README advises three things. Keep patterns simple and avoid complex regex. Use specific event types, such as `bash` or `file`, instead of `all`, which triggers on all events. Limit the number of active rules.

A rule about shell commands, for instance, belongs on `bash` with a short pattern:

```markdown
---
name: block-dangerous-rm
enabled: true
event: bash
pattern: rm\s+-rf
action: block
---
```

To shrink the active set, he reviews his rules with `/hookify:list` and sets `enabled: false` on the ones he no longer needs.